Every section of Ingrid's report on her translation agency is green or yellow, yet the headline status is red. She suspects a mistake.

It may be the override at work. In the business-pulse skill of Anthropic's Small Business plugin, the overall status of the pulse is normally the worst section status, so a mix of green and yellow would give yellow. The thresholds file adds one exception: if any individual risk names a specific customer with a dollar amount and a deadline within 7 days, the overall status rolls up to red regardless of section colors.

If Ingrid's pulse lists a named client, a sum at stake and a deadline five days away, all three conditions are met and the headline turns red. Without such a risk, the worst section sets the overall color.